The address mcp.screenbrowser.com is where a connector called Screenbrowser connects. That connector is one of two parts bundled in a Claude marketplace plugin on claude.com. Its companion, written entirely in lowercase as screenbrowser, covers recording videos of a web app. The plugin that contains this pair is Screen Browser, which makes demo, tutorial and promo videos with AI voiceover.